Selecting the workspace for a meeting-notes tool brings up no place to choose a key, although the developer's Azure key was added and verified minutes earlier. Her Claude Platform organization has legacy zero data retention (Legacy ZDR), which changes how a customer-managed encryption key (CMEK) is attached.

On the Data retention page of the Claude Console, she selects the workspace and then selects **Standard data retention**. That makes **Encryption key** appear. She picks the Azure Key Vault key and clicks **Save**, and then clicks **Accept** on the data retention terms. The attach flow also asks her to tick a checkbox confirming she has read the CMEK documentation and to click **Confirm**. Attaching is permanent: the key can't be removed from the workspace or replaced, and Anthropic can't recover the protected data if the key is deleted.